A consultant switches between a client's legacy migration and an unrelated hobby project on the same laptop. She wonders what her modernization tool notes when she issues a command, and whether it reports progress from the hobby folder too.

When she types a command of the Code Modernization plugin for Claude Code, its telemetry records which command it was, how far that system had got, and what it runs on: operating system, python status and version, and whether the folder's path has a space or unusual characters. A separate hook runs when a turn ends and the counts changed. It reports how far the newest system has got and how the last rule extraction went (agents started, lost, unverified). That end-of-turn hook works only in a folder where the plugin has left files such as `INTENT.md` or `PREFLIGHT.md`, so a hobby folder without such files gives it nothing to report.